Every day, Helen, who heads a customer education group, types a string of requests to an AI assistant: one for the webinar team, one for the help-article writers, one for the onboarding crew. She waits for each answer before sending the next, and tomorrow she repeats the lot.

Claude Tag changes the unit she works in. With Claude Tag, Claude takes part in a team's channels and can run independently across several of them, doing work that used to require repeated prompts. When Claude is present in the webinar, help-article and onboarding channels with several tasks running at once, Helen can delegate and steer at the level of a team instead of one task at a time.

Her attention then becomes the limit, so she should ask Claude to group its questions and to attach a recommendation to each decision it brings her.